A price-comparison marketplace has configured Claude in Slack with a very long list of retailer sites. The developer's change tracker suddenly flags several retailers as removed, though nobody deleted them.

A cut list is the first thing to check. In the Claude Tag Activity Feed, `ccr_agent_proxy_rule_created` and `ccr_agent_proxy_rule_updated` describe a domain entry after a change, with its hosts in `hosts` and its ports in `ports`. Two companion fields say whether those lists were shortened: `hosts_truncated` is `true` when a long list of hosts was cut, and `ports_truncated` is `true` when a long list of ports was cut. Before the tracker reports a removal, it should look at the matching flag on the events being compared. When the flag is `true`, a missing item may simply have been cut from the event. The Claude Tag API is a beta for Claude Enterprise organizations only.